**Which env vars does `docker compose run --rm setup` need for a token rotation?**

Three are always exported when you re-run the setup component of a Claude Platform MCP tunnel (research preview, Docker Compose, programmatic access): the Workload Identity Federation rule ID, your organization ID and a fresh OIDC identity token. Two others are conditional. Set `TUNNEL_ID` only if you set it during install, and set `ANTHROPIC_WORKSPACE_ID` if the federation rule is scoped to a workspace.

```bash
# export TUNNEL_ID=tnl_...   # only if set during install
export ANTHROPIC_FEDERATION_RULE_ID=fdrl_...
export ANTHROPIC_ORGANIZATION_ID=00000000-0000-0000-0000-000000000000
# export ANTHROPIC_WORKSPACE_ID=wrkspc_...   # if the rule is workspace-scoped
export ANTHROPIC_IDENTITY_TOKEN=...
```

Increment `--token-version` in `docker-compose.yaml` as well, or the setup binary refuses to rotate.